# Questions administrators ask about the Connect storage dialog for Amazon S3

With Enterprise Frontier Safeguards (EFS), a beta on Claude Platform, customer-owned storage holds a workspace's Sealed Safety Data in a bucket in your own cloud account. These answers cover the Claude Console route for Amazon S3.

**Can I point the dialog at a bucket we already have?**
No. After you pick **Amazon S3** and click **Continue**, the dialog asks for the AWS account ID and AWS region where the bucket will be created, plus a name under **New bucket name**. That name must not match a bucket you already own.

**Do I have to use CloudFormation?**
It is one of three choices in the **Create in AWS** step. The other two are **Terraform** and **Your own tooling**. Someone who has already run that step's file moves on to **Test setup**.

**What does Test setup look at?**
Anthropic examines the bucket, its key, and the roles for Sealed Safety Data, and it lists whatever needs fixing. After a pass, the bucket can be selected for each workspace that should use it.

**The bucket has a KMS key. Is a customer-managed key also mandatory?**
It isn't required, though Anthropic strongly recommends one for any workspace on customer-owned storage. It comes on top of the bucket's own KMS key.

**Will Safety Cases and Transcripts land in the same bucket?**
That is governed by **Safety Case and Transcript storage** on the workspace's **Data retention** page. On Claude Platform on AWS, you select your bucket there as well. On Claude Platform the setting is optional, and you can choose your bucket only if it can receive Transcripts and Safety Cases. When no bucket is set there, your team receives Safety Cases only if your organization has access to the Safety Cases API.